If delegated work in Claude Code comes back without following a rule from `CLAUDE.md`, check which subagent did it. Two built-in agents don't load that file when they start, so the way to give them the rule is to repeat it in the prompt that delegates the task. Those two agents are Explore and Plan.